**The QuickBooks product report shows `% of Sales` as 100.0%. That means it accounts for all company revenue, right?**

No. In the example ledger given for Trap 5 of the QuickBooks report traps file in Anthropic's Small Business plugin, the product report returned one product, Wholesale Coffee, at USD 36,587.65, while the profit-and-loss report (P&L) for the same quarter showed USD 971,794.04 of income. The product report covered 3.8% of the business, and nothing in the payload said so. The `% of Sales` field still read `100.0%`, because it measures a share of the rows returned and says nothing about the share of the whole company.